**How to use alpha channel mode in the Zoom Windows Meeting SDK**

Alpha channel mode supplies a mask that separates participants from their backgrounds, which helps when rendering them in custom virtual environments. The Zoom plugin's raw video capture guide lists two requirements: the user must be the meeting host holding a raw streaming token, and the mode is used together with raw data capture.

1. Obtain the video controller, confirm that the mode is available, and switch it on. A successful call returns `SDKERR_SUCCESS`, and `IsAlphaChannelModeEnabled()` tells you afterwards whether the mode is active.

```cpp
IMeetingVideoController* videoCtrl = meetingService->GetMeetingVideoController();
if (videoCtrl->CanEnableAlphaChannelMode()) {
    SDKError err = videoCtrl->EnableAlphaChannelMode(true);
}
bool isEnabled = videoCtrl->IsAlphaChannelModeEnabled();
```

2. Listen for changes by implementing `IMeetingVideoCtrlEvent`. The boolean argument says whether the mode is on.

```cpp
class VideoCtrlEventListener : public IMeetingVideoCtrlEvent {
public:
    void onVideoAlphaChannelStatusChanged(bool isAlphaModeOn) override {
        std::cout << "[ALPHA] Alpha channel mode: " 
                  << (isAlphaModeOn ? "ON" : "OFF") << std::endl;
    }
    // ... other IMeetingVideoCtrlEvent methods
};
```

3. Read the mask from each raw frame. With the mode on, the frame object `YUVRawDataI420` returns the mask from `GetAlphaBuffer()` and its length from `GetAlphaBufferLen()`. No mask is present when the mode is off or unavailable, so test both values and fall back to ordinary processing.

```cpp
void onRawDataFrameReceived(YUVRawDataI420* data) override {
    char* alphaBuffer = data->GetAlphaBuffer();
    unsigned int alphaLen = data->GetAlphaBufferLen();
    if (alphaBuffer != nullptr && alphaLen > 0) {
        ProcessWithAlphaMask(data, alphaBuffer, alphaLen);
    } else {
        ProcessNormalFrame(data);
    }
}
```